For its crop-planning agent, a farm cooperative lists three database hosts in one connection string, but only two ports. After an upgrade, the agent server won't come up.

Self-hosted Claude Managed Agents starts only if each database connection string follows certain rules, whichever release you upgrade from. Three of them concern where the string points:

- **Ports:** Give a single port, or one port for each host. Three hosts take one port or three, so two is the cooperative's fault.
- **Host:** Name it in the string, in its PostgreSQL service file, or in `PGHOST`.
- **URL query:** The part after the `?` must not give a different user, password, host, port, or database from the rest of the URL. When it does, keep the query's value and delete the other.

Check every string in your database settings against these rules before upgrading.